`organization_role` and `oauth_scope` jointly bound a Workload Identity Federation token on Claude Platform. The role belongs to the service account, is either `developer` or `admin`, and determines which scopes a federation rule can grant. The scope belongs to the rule and is a ceiling that the minted token never exceeds. Only what both allow takes effect: an `admin` account behind a `workspace:developer` rule gets Claude API access in the rule's workspace and nothing more.